**Waiting for DNS while proving a Linked billing domain**

There is no need to keep the dialog box open while a DNS record takes effect. The Claude Console hands out the same record until its expiry, so a developer can close the box and return later, either publishing the Linked billing app again or redoing the identical edit to the live app. In the Claude Platform OAuth beta, the sign that the DNS change is still pending is a domain that keeps reading **Not proven**.